`GET /v1/compliance/apps/sessions/local/{session_id}/messages` is the Claude Compliance API endpoint that returns the transcript of a local session, meaning a session that ran on a user's machine. It is available only to Claude Enterprise organizations, and coverage of some products is in beta. Authenticate with a Compliance Access Key that has the `read:compliance_user_data` scope. Replace `{session_id}` with the session's ID in this cURL request:

```bash
curl --fail-with-body -sS \
  "https://api.anthropic.com/v1/compliance/apps/sessions/local/{session_id}/messages" \
  -H "x-api-key: $ANTHROPIC_COMPLIANCE_ACCESS_KEY" \
  -H "anthropic-version: 2026-10-21"
```